A bakery's marketing assistant keeps the shop's product photos in Picsart's online storage. Before she builds videos through Claude, she asks whether the plugin has tools for reaching that storage and for getting finished files out.

The Claude marketplace listing for Picsart Media Studio includes four tool names that bear on her question:

```
picsart_media_drive_list
picsart_media_drive_save
picsart_media_export
picsart_media_job_status
```

The two with `drive` in the name line up with the plugin's description, which says scenes can use Picsart Drive files and that results can be saved to the user's Picsart Drive. `picsart_media_export` lines up with the listed "Preview and Export" use, whose example prompt renders an MP4 and a GIF. `picsart_media_job_status` is listed alongside them. The listing shows all four as names only.